Server-side fallback on Claude Platform reports every attempt within one response. When a model refuses a request and another model is tried, that single response covers both the refusal and the retry. The attempts are still priced separately: the refusal at the prices of the model that ran it, if the refusal is billed at all, and the retry at the prices of the model that took over. Server-side fallback also applies fallback credit for you.